Adverse event analysis, safety monitoring, drug approval processes and regulatory decisions are the areas in which government and regulatory agencies are meant to benefit from scientific tools connected to Claude. The stated aims are improved analysis, comprehensive monitoring, accelerated approvals and enhanced decision-making. The tools come from the ToolUniverse integration, available as a desktop extension in the Claude Desktop App. ToolUniverse acts solely as an integration platform for external databases and does not take responsibility for how accurate or complete they are.